**Q: I believe Adobe's Customer Journey Analytics plugin for Claude only has find tools for metrics, dimensions and segments. Am I missing any?**

Five are missing from that count. The Adobe Customer Journey Analytics plugin lists eight tools with the `find_` prefix on its Claude marketplace page. The three you have in mind are `find_Metrics`, `find_Dimensions` and `find_Segments`. The other five are `find_DataViews`, `find_CalculatedMetrics`, `find_Audiences`, `find_DateRanges` and `find_Projects`. With eight members, the `find_` group is the largest among the plugin's 24 tools.